**What Claude Models on Google Cloud (Anthropic managed) covers**

Claude Models on Google Cloud (Anthropic managed) is the Claude API operated by Anthropic and reached through a Google Cloud project, with Google Cloud taking care of access and billing. Its features fall into four areas: Messages API features, Claude Managed Agents, Claude Code, and administration and compliance.

The first area starts with the Messages API and the Models API. Around them sit batch processing, the Files API, token counting and message streaming, including fine-grained tool streaming. For input and grounding, the offering has citations, search results, PDF support, vision (images) and multilingual support. Fast mode and data residency are available too.

Claude Managed Agents, the second area, spans agents, sessions, sandboxes and scheduled deployments. Sessions are available, together with a set of beta features: agent configurations, async tools, cloud sandboxes, self-hosted sandboxes, event deltas, GitHub access, memory stores, multiagent orchestration (with dynamic workflows and session threads), outcomes, permission policies, scheduled deployments, session budgets and vaults. The first two areas overlap, because certain Messages API features, the Files API and the MCP connector among them, work with Managed Agents as well.

The third area is Claude Code, which a developer can use with a Google Cloud project through this offering. The fourth deals with workspaces, user profiles, reporting and compliance APIs, encryption keys and data handling options.

Availability on the platform and support by a given model are separate questions. The **Availability** section on each feature's page answers the second one by showing which models support the feature. A feature that appears in neither the supported lists nor the list of unsupported features is a question for your Anthropic account representative.